In a game studio's chat tool, a level build finishes just as a designer types a new question. The developer's code appends the designer's text first and the build outcome second, and the Claude Messages API sometimes answers with an `unexpected tool_use_id` error and sometimes with a 404.

The app uses async tools on a message thread. A running result (one that reports a call as still in progress) or a late result (one sent after the call's first result) goes on a continue request, meaning any request after the one that created the thread, like any other new message. Position matters for the late result. It belongs in the request's first message, and within that message it comes before any text. Placed elsewhere in `messages`, it can cause either of those two errors.

The fix is to put the build's result ahead of the designer's question, in the first message.